On a new iPhone, after a reinstall, or after signing back in, expect the widgets to return without their old entries. Opening the Claude app restores them, but earlier streaks, counts, and lists aren't recovered. Two steps may have to be repeated: placing each widget on the Home Screen and granting its access by tapping "Allow." This describes Home Screen widgets made in a chat with Claude for iOS, which the Pro, Max, and Ultra plans offer in beta.